**Shape of an inline `hooks` object in `plugin.json`**

An inline `hooks` object in a Claude Code plugin's `plugin.json` manifest has three nested parts: an event name as the key, a `matcher` inside each entry, and a list of hook actions under an inner `hooks` key. In the plugin-dev manifest reference's example, the event is `PreToolUse`, the matcher is `Write`, and the single action has type `command` with a `timeout` of 30.

```json
{
  "hooks": {
    "PreToolUse": [
      {
        "matcher": "Write",
        "hooks": [
          {
            "type": "command",
            "command": "bash ${CLAUDE_PLUGIN_ROOT}/scripts/validate.sh",
            "timeout": 30
          }
        ]
      }
    ]
  }
}
```